# Code review: a read-only reviewer subagent for Claude Code

A teammate proposed a custom Claude Code subagent that reviews code without changing it. Its markdown body holds the review instructions, its `tools` list includes `Agent`, and its frontmatter contains this line:

```yaml
omitClaudeMd: true
```

**Comment 1: delegation.** With `Agent` in `tools`, the reviewer can spawn other subagents. A read-only reviewer shouldn't. Drop `Agent` from `tools`, or name it in `disallowedTools`.

**Comment 2: what the flag removes.** `omitClaudeMd: true` starts the subagent without the user, project, and local CLAUDE.md instruction files. Only managed policy files load, and even those are skipped if the definition is delivered through managed settings. The field works the same way in `--agents` JSON.

**Comment 3: the `vendor/` rule.** The project's CLAUDE.md says to ignore `vendor/`, and this reviewer won't get that file at startup. For most rules that is fine, since the main conversation still has CLAUDE.md when it reads the results. This one affects what the reviewer reads, so repeat it in the prompt you give Claude when delegating.

**Comment 4: the checklist skill.** The pull request assumes a skill invoked earlier in the session carries over. It doesn't for a non-fork subagent. List the skill in the `skills` field, and its whole content is preloaded. Built-in agents have no preloaded skills.

**Comment 5: response format.** The author expects their output style to apply. A subagent runs on its own system prompt, here the markdown body plus environment details Claude Code adds, so the output style has no effect unless the subagent is a fork. Write the wanted format into the body.